**Editing product data and inventory**

Changing a title, price, availability or identifier, working with regional and local inventory, and adding or removing a product are Google Merchant Center tasks that concern the products themselves. For Claude users, the Google Merchant Center by Markifact plugin groups this work into a single skill that operates through Markifact. That skill's name is google-merchant-center-products.